**Why data has to be reloaded after an idle chat**

Returning to an analysis after a break and watching Claude rerun code to reload a dataset doesn't mean files were lost. Memory in an idle chat may be cleared sooner in the cloud, which is the default place for code to run now that Claude Science works inside a Claude chat and no longer as a standalone app. Team and Enterprise organizations may also find certain features unavailable, with scientific database search and remote compute connections as examples.